# `orgPluginSettings` array form

`orgPluginSettings` is the Claude Desktop configuration key that sets permissions for MCP (Model Context Protocol) tools delivered by plugins. Claude Desktop v1.40609.0 (2026-08-27) published it as an array:

```json
[
  {
    "serverName": "<string>",
    "tools": [{ "toolName": "<string>", "permission": "ask" }]
  }
]
```

That release deprecated the `{ "mcpServers": {…} }` record form. After October 7, 2026, 12:00 PM Pacific Time, the record is rejected and every plugin-delivered MCP tool is blocked until the value is rewritten. Desktop 1.15200.0 and later read the array; older desktops ignore it and enforce no tool locks.